**Representing a new customer before they approve**

Suppose two customer Claude organizations plan to pay for the Claude API requests that your product makes for them, and you have no record for either on the Claude Platform yet. You create two records, one for each organization, and give each a name plus your own customer ID in `reference_id`. These records are user profiles, the first step of linking in Linked billing (a Claude Platform OAuth beta). A customer who already has a profile needs no new one.